**Q: Does everyone get the same sign-off at the end of the litigation-legal cold-start interview?**

The closing message depends on the role. Under the cold-start-interview skill in the litigation-legal plugin (anthropics/claude-for-legal), `in-house` users hear that their practice profile is written and that every matter intake will read from it, and they are invited to run `/litigation-legal:matter-intake` on their most live matter. `solo` users get the same invitation, to see what intake looks like with their configuration.

A `firm-associate` user is shown the case theory as captured and asked to check the pivot fact, the fact the case turns on. Claude then asks: "What's the next deadline? Let's start there."